**Q: For a hobby project I'd like actual model weights under a known license instead of a hosted endpoint. Does Voyage AI publish anything like that?**

It does: `voyage-4-nano` is an open-weight text embedding model released under the Apache 2.0 license. You download it from Hugging Face at `https://huggingface.co/voyageai/voyage-4-nano` and run it yourself.

Running it yourself is required, because `voyage-4-nano` is not available through the Atlas Embedding and Reranking API. The model belongs to Voyage AI's latest generation, has a 32,000-token context length, and defaults to 2048-dimension vectors. Voyage AI by MongoDB is one outside provider you can pair with Claude Platform, since Anthropic has no embedding model to offer.